The Claude Financial Data Analyst quickstart lets Claude generate charts based on the context and the data being analyzed. Six types are available. Line charts show time series data and trends, and bar charts compare a single metric. Multi-bar charts compare multiple metrics. Area charts show volume or quantity over time, stacked area charts break a whole into components, and pie charts serve distribution analysis. The app runs on Claude Haiku 4.5 and Claude Sonnet 5.5.